**Breakdown-diagnosis mitigations for stale exports**

Claude for Manufacturing's `breakdown-diagnosis` skill has three built-in mitigations for when it reads a maintenance export that may be out of date, and it says any one of them recovers most of the value:

1. An on-demand export that the technician can trigger before the run.
2. Pasted or uploaded work orders for that asset.
3. A spoken description of recent work, given in conversation.

The skill counts the third as real evidence, and its example is a technician saying "We were in there last Tuesday for the same thing."